An agency member who wants Claude Desktop to search an Outlook inbox, look through calendar entries, find a document on SharePoint or OneDrive, or read a Teams chat needs the Microsoft 365 connector, which is set up in Claude for Government. Having Claude send a message, move a meeting, create or replace a file, or post in Teams uses that same connector, but those actions are available only with the write permissions that the administrator selects for it.